# Annotated terminal session: preparing a shell for Claude Managed Agents on Amazon Bedrock

The commands below ready one shell for a Python program that calls Claude Managed Agents, which is in beta on Amazon Bedrock.

```bash
unset AWS_BEARER_TOKEN_BEDROCK
export AWS_REGION="<region>"
```

**Line 1.** Claude Managed Agents requests carry a signature made from an IAM role's AWS credentials. Bearer tokens from Claude in Amazon Bedrock (`bedrock-mantle`) don't work here. Clearing the variable makes the client sign with the AWS credentials.

**Line 2.** Replace the placeholder with a region where Claude Managed Agents is available. The SDK client addresses its requests to `https://bedrock.{region}.amazonaws.com/anthropic`.

The program then builds the client. No keys are passed in, because the default AWS credential chain supplies them:

```python
from anthropic import AnthropicBedrock

client = AnthropicBedrock()
```

Suppose the client can't obtain the role's credentials. Upgrade the SDK to the newest version and try again. Only if the problem remains, use AWS CLI version 2 to load a profile's credentials into the shell, substituting the real profile name for `my-profile`:

```bash
eval "$(aws configure export-credentials --profile my-profile --format env)"
```

Two consequences follow for this shell. The exported credentials now outrank `AWS_PROFILE`, so they are used no matter which profile that variable names. They also have a limited life, and after expiry the fix has two parts: run the `eval` line again, then restart the Python program.